**Payroll questions and the skill they lead to**

An owner might ask Claude "did everyone clock out" or "why is payroll so high this week," or simply say "run payroll" or "check the timecards." In Anthropic's small-business plugin, any such mention of payroll is meant to lead to one skill. The same skill is the intended next step after cash-flow-snapshot if the owner is anxious about payroll clearing. That skill is payroll-prep.